**Surely a pause happens between tool calls, after the last one has finished? If so, why would the continuation care which tools I list?**

The pause isn't guaranteed to fall there. On the Claude API, a response with `stop_reason: "pause_turn"` can end on a `server_tool_use` block, which records a call to a tool that Anthropic runs, while that tool has not executed yet. For example, the last block might be a `web_search` call with no `web_search_tool_result` after it.

That pending call is why the tool list matters. If the continuation request leaves out the tool, the API answers with a validation error. Include the same tools in every continuation of a paused turn, even when it looks as if enough searching has been done.